Organizers of a weekend hackathon on public transport apps let teams pick any language for their first call to Claude. A mentor wants one card to hand out so that nobody stalls at launching the starter program.

Each Claude API quickstart built on an Anthropic SDK starts with one command from the project directory:

```bash
# Java, Gradle project
gradle run

# Java, Maven project
mvn compile exec:java -Dexec.mainClass=QuickStart

# PHP
php quickstart.php

# Ruby
bundle exec ruby quickstart.rb

# Rust
cargo run
```

Java has two entries because the build tool decides the command: Gradle's build file names `QuickStart` as the main class, while Maven receives it on the command line. Java also needs JDK 25 or later. The PHP and Ruby commands name the script file, with Ruby going through `bundle exec`. The Rust command names no file, and its code lives in `src/main.rs`.